**When the user sends a fourth message, which parts come from cache?**

*Experienced with the Claude API, new to automatic caching. I resend the full history each time with a top-level `cache_control`.*

Call the messages User(1), Asst(1) and so on. The previous request ended at User(3) and cached everything up to it. The new request ends at User(4), so the system prompt through User(3) is read from cache. Only two items get written: Asst(3), the assistant reply that followed User(3), and User(4), the new message.

The pattern repeats on each turn. Every request caches up to its last cacheable block, and the breakpoint advances on its own, so you update no markers between turns. The default cache lifetime is 5 minutes, refreshed at no additional cost whenever the cached content is used.